With async tools, a Claude Managed Agents (beta) client answers every subagent tool call at the event for that call. In a multiagent session, a subagent's calls that need the client are cross-posted to the primary thread, so they arrive on the session stream. The reply, either `user.tool_confirmation` or `user.custom_tool_result`, belongs in the handler for the call's own event. An idle event is not the place to answer from.